**Q: Connector request vanished from the list. Nobody approved or denied it. Why?**

Check whether the person who asked for it is still in your organization. A Connector Request, the record that gathers members' requests for one connector in claude.ai's connector directory, counts only the requests of current members. When a member leaves, their requests stop counting.

If other current members asked for the same connector, the record stays in the list. If the departing member was the last requester, `GET /v1/organizations/connector_requests` no longer returns that Connector Request at all. The list therefore covers what current members have asked for and leaves out what former members requested. This endpoint belongs to the Connectors API, which is in beta for Claude Enterprise organizations only.